After turning on command sandboxing in Claude Code, Lena assumed everything in her session was fenced in. Then she noticed that an MCP server she had added for her issue tracker could still touch files anywhere on her laptop.

That is expected. The sandboxed Bash tool in Claude Code works per command and has gaps she should know about. MCP servers, command hooks, and plugin monitors are separate processes, and they run on the host without its constraints.

Built-in tools like Read, Edit, and WebFetch are also outside the Bash sandbox. They execute within the Claude Code process and do not spawn arbitrary code. What controls them is permission rules for a path or a domain, so if Lena wants to limit which files Edit changes or which sites WebFetch reaches, permission rules are where she sets that.